**Q: After "/ship didn't commit your uncommitted work" on my open PR, I assume Claude still reviewed those edits and that my local commits stay local. Correct?**

Neither is safe to assume. In Claude Code, the `/ship` review covers your uncommitted work only in the case where no watch can start. A watch is Claude's continued work on the pull request from your session.

Otherwise, a review doesn't cover the uncommitted edits, and any commits that you haven't pushed can go up with Claude's next push. To get the newer work onto the pull request, commit it yourself and run the `git push` line if the message gives one, or run `/ship` again when the message says to.